**Q: Fields on the user message class, Python Agent SDK? Which are required?**

Only `content` is required. `UserMessage` is the dataclass for user input:

```python
@dataclass
class UserMessage:
    content: str | list[ContentBlock]
    uuid: str | None = None
    parent_tool_use_id: str | None = None
    tool_use_result: dict[str, Any] | None = None
    origin: MessageOrigin | None = None
```

`content` holds either plain text or a list of content blocks. The other four default to `None`. `uuid` is the unique message identifier, and `parent_tool_use_id` is the tool use ID when the message is a tool result response. `tool_use_result` carries tool result data where applicable, which the SDK passes through from the Claude Code CLI unmodified. `origin` gives the message's provenance and requires Python Agent SDK 0.2.137 or later.